**Q: I'm putting together reference links for our team wiki and want the detailed docs for Claude Fable and Claude Mythos. Do I need two links per version, or how does that work?**

One link per version is enough. A Claude Fable model and the Claude Mythos model with the same version number share a system card, the detailed document Anthropic publishes about its models. The three pairings are:

- Claude Fable 5.2 and Claude Mythos 5.2: https://www.anthropic.com/document/claude-fable-5-2-mythos-5-2-system-card
- Claude Fable 5.1 and Claude Mythos 5.1: https://www.anthropic.com/claude-fable-5-1-mythos-5-1-system-card
- Claude Fable 5 and Claude Mythos 5: https://www.anthropic.com/claude-fable-5-mythos-5-system-card

Copy the addresses exactly, since only the 5.2 URL includes `/document/` in its path.